A school's homework assistant connects Claude to a hosted gradebook tool server that offers many operations. The developer wants only the assignment lookup available, and he has been adding "never use the other tools" to the prompt.

The MCP connector, a beta Messages API feature for remote Model Context Protocol (MCP) servers, handles this in configuration. It can enable all of a server's tools, allowlist specific tools, denylist unwanted ones, or give individual tools custom settings. These choices live in the `mcp_toolset` entry in `tools`, where per-tool `configs` override `default_config`. An allowlist turns everything off by default and enables one tool:

```json
{
  "type": "mcp_toolset",
  "mcp_server_name": "gradebook",
  "default_config": {"enabled": false},
  "configs": {"list_assignments": {"enabled": true}}
}
```

For a denylist, he leaves `enabled` at its default of `true` and sets it to `false` for the unwanted tools.